**Q: If I push `OTEL_LOG_MANAGED_SETTINGS` through server-managed settings, will all our Claude Code users get hit with an approval prompt?**

No. Server-managed settings can set `OTEL_LOG_MANAGED_SETTINGS` without Claude Code showing the security approval dialog. The variable's effect is limited: it adds your organization's own policy, in redacted form, to an event your organization is already receiving.

That event is `claude_code.managed_settings_resolved`, the OpenTelemetry event (Claude Code v2.1.274 or later) that logs the managed settings a session resolved. With `OTEL_LOG_MANAGED_SETTINGS=1`, it includes the redacted `managed_settings.settings` attribute and the `managed_settings.resolved_sha256` digest, in addition to the managed sources and policy helper state it carries by default.